A product manager at a small fintech team has three versions of a checkout flow in different states. One is deployed at a public web address, one exists only as a clickable Figma mockup, and the third was generated over a weekend in Lovable. He wonders whether he needs a separate testing method for each. With the TheySaid plugin for Claude, he does not. The plugin launches AI usability tests against live URLs, Figma prototypes, or designs built in tools like v0, Bolt and Lovable. All three of his versions fall inside that range, so he can point a TheySaid test at the deployed URL, at the Figma prototype and at the Lovable build from within his Claude conversation.